**`resources/templates/list` (MCP request)**

`resources/templates/list` is the Model Context Protocol (MCP) method, in specification version 2026-07-28, that a client calls to discover a server's resource templates. These templates are URI patterns for parameterized resources. The method takes an optional `cursor` parameter and supports both pagination and caching.

```json
{
  "jsonrpc": "2.0",
  "id": 3,
  "method": "resources/templates/list",
  "params": {
    "cursor": "optional-cursor-value"
  }
}
```

For brevity the example leaves out the `_meta` request metadata. Every real request MUST include the required `_meta` fields.